**I've always thought of Claude's Agent Skills as one-trick add-ons. Can several of them work together, and what else do they buy me?**

They can be combined. Composing capabilities is one of the three key benefits of Agent Skills, the modular packages of instructions, metadata, and optional resources that extend Claude: you combine Skills to handle complex, multistep tasks. The second benefit is specialization, meaning you tailor Claude's capabilities for domain-specific tasks. The third is less repetition, since you create a Skill once and Claude uses it automatically from then on when it is relevant. A job that involves spreadsheet work and then a slide deck is the kind of multistep task where combining Skills applies.